Staff at Ingrid's publishing house say they sign in to Claude Desktop on 3P more often than they would like. She opened the IAM Identity Center permission set used for Amazon Bedrock and considered changing its **Session duration** to fix that.

That setting controls something else. The permission set's **Session duration** sets how long each set of temporary AWS credentials lasts before the app requests a new set from IAM Identity Center, and it should be between 8 and 12 hours. It does not control how often users sign in. Sign-in frequency follows the access portal session duration, so that is the value Ingrid should look at. The permission set applies to the named-profile and in-app AWS sign-in approaches.